**Bug or expected behavior? A decision guide for the assistant-ui × Claude Managed Agents quickstart**

This guide covers five symptoms in `managed-agents/assistant-ui` (anthropics/claude-quickstarts), a chat frontend backed by Managed Agents sessions.

**Replies land whole, with no token previews.** Look for an `event_start` event. Streaming through `event_deltas` belongs to the 2026-07-01 Managed Agents update and rolls out per organization. Where it is not enabled, the parameter is silently ignored and no `event_start` arrives. This is not a bug, and the same code path handles it, so confirm which behavior the organization has before changing streaming code.

**The reasoning part is empty.** Leave it alone. `agent.thinking` marks the start of work and holds no reasoning content. The empty part is intentional, and a component that displays `thinking.text` has nothing to read.

**Allow returns `Tool execution was interrupted by a crash. Please retry.`** The quickstart's setup guide calls this expected when a `bash` approval has been left for several minutes. The gate waits forever, but the sandbox does not stay hot. The command is re-issued behind a second, fresh gate and runs in the warm sandbox, with the failed attempt shown in red above the retry.

**A confirmation fails with `400 no non-archived thread is waiting on tool_use_id`.** This one needs action. It can happen when several tools block at once and a second send races the first. Refetch the latest `requires_action`, the stop reason that lists pending approvals, and answer only what remains. Confirmations belong in one `events.send`, which is why the controller debounces clicks into a batch.

**A turn is slow.** Do not resend, since that queues a duplicate. The composer's stop button sends `user.interrupt`. Closing the tab only drops the SSE response while the agent keeps working, and the reply appears in history.